**Reading `-32001`, `-32602` and `-32603` from Zoom MCP**

Error codes `-32001`, `-32602` and `-32603` belong to the Model Context Protocol (MCP) layer when a call to Zoom's hosted server fails. They are not the only kind of failure: permission or resource problems in the style of the Zoom API can also occur underneath and reach the client inside the MCP response. The Zoom plugin for Claude, in its zoom-mcp skill, describes this two-layer split for the Zoom MCP server as error layering.